Ordinary tickets and channel requests can enter the development pipeline by the same route as incidents. Claude sorts each request by size: a contained fix becomes a pull request that goes through the review gate, while bigger work becomes an `intent.md` planning document that begins at Stage 1: Plan, so the lifecycle generates its own next input. Requests reach Claude by a tag on a ticket over MCP or a question in the channel. Anthropic's AI-native SDLC playbook of August 2026 assigns this non-incident work to Claude Tag, Claude's presence in Slack.